Workspaces, service accounts, federation rules, and Workload Identity Federation issuers are examples of Claude Platform organization resources that can be managed as code. The same holds for Claude Managed Agents resources, including vaults, skills, environments, and agents. The tool for both groups is the Terraform provider that Anthropic released as a beta on December 3, 2026. To install it, use the Terraform Registry and the source address `anthropics/anthropic`.